Kwabena runs infrastructure for a small logistics startup. His developers asked him to let their GitHub workflows call Claude without a stored key, and he wants to know where the work begins and whether he is the right person to do it.

The feature is Workload Identity Federation for Claude Code Action, in which the workflow's GitHub Actions OIDC token is exchanged for a short-lived Anthropic access token. It needs a one-time setup in the Claude Console, under **Settings → Workload identity**, and that setup requires admin access to the Anthropic organization.

The first step is to register an issuer for GitHub Actions. Kwabena enters these values:

- Issuer URL: `https://token.actions.githubusercontent.com`
- JWKS source: `discovery`

Once the issuer is registered, the remaining one-time steps are creating a service account and creating a federation rule that targets it.